**The fresh-thread check for GitHub access in Claude Tag**

The fresh-thread check is the second step when Claude Tag can't reach a GitHub repository in a Slack channel, coming right after confirming that the repository is granted to the channel. A new thread picks up every configuration change, so test in one before investigating anything further, such as the GitHub App installation. Ask Claude to read a file from the repository. If the repository is granted, that request works in the new thread.